**Taking over admin duties for our Claude organization. What are my options for editing rate limits, and at which level?**

At the workspace level you have two. From code, use the Set Workspace Rate Limits endpoint of the Rate Limits API, which requires Admin API credentials and is not available on Claude Platform on AWS. By hand, open the Rate limits page in the Claude Console, pick the workspace in the **Workspace** dropdown menu, and click **Edit** next to the model.

At the organization level, the Rate Limits API lets you read the limits but not update them. If the organization as a whole needs higher limits, you have to request them. A workspace override can't work around that, because the lower of the override and the organization-level limit applies.